An approval in Claude Approvals can count toward a policy's requirements when it meets conditions on the account, the channel, and the commit. The account that gives it needs write access. It has to be given in a GitHub review or in an `@claude approve` comment. And it has to be on the pull request's latest commit, or on an earlier commit whose approval still counts after later pushes.